A couple renovating a small house tells a store's assistant they have a fixed sum for furnishing it. They think in rooms, and they want to see where the money goes before agreeing to anything.

The `planning-goals` skill in Anthropic's anthropics/commerce-agents shopping agent tells Claude to cut a goal into three to eight steps along the lines the customer will work in, such as a day, a person, a room or a phase. Each step is labeled in the customer's own words, so if they say "the den", the step is called that. Since this couple stated a budget, Claude splits it across the steps in round numbers and shows the split. The larger shares go to the steps that carry the goal, and the rest receive less.